About 100 words of a Claude skill, its name and description, sit in context at all times. The SKILL.md body, under 5k words of instructions, arrives only once the skill triggers. Bundled resources come last and only as Claude needs them, and they are treated as unlimited in size, since a script can run without its text entering the context window. This staged approach to managing context is called progressive disclosure in skill-creator, the guide for building skills found in the financial-analysis plugin of the anthropics/financial-services GitHub repository.